**My tool returns nothing. What do I put in `content`?**

*It performs an action and has no output. Do I need a placeholder like "OK"?*

No placeholder is required. In the Claude API, `content` is optional on a `tool_result` block, the block that answers Claude's tool call. An empty result has just `type` and `tool_use_id`:

```json
{
  "role": "user",
  "content": [
    {
      "type": "tool_result",
      "tool_use_id": "toolu_01A09q90qw90lq917835lq9"
    }
  ]
}
```

For tools that do have output, `content` takes either a string or a list of content blocks. Those blocks can be of type `text`, `image`, `document` or `search_result`. Results for members of the computer use and browser use toolsets accept a narrower set: `text` and `image`, plus one `browser_state` block for browser use.